Mechanics using a bicycle repair app paste in links to manufacturer manuals, and an agent is supposed to open each link and write a parts checklist to a file. The developer built it with Claude Managed Agents on the Claude API and has now been asked to move it to Amazon Bedrock.

Part of the design carries over and part does not. Amazon Bedrock offers the Managed Agents agent toolset, the set of built-in tools Claude calls within a session, in beta for all models. Two tools are excluded on that platform: `web_fetch`, which fetches content from a URL, and `web_search`, which searches the web. Writing the checklist relies on `write`, which the exclusion does not touch, but opening links relied on `web_fetch`, so that step needs rethinking. For searching the web, a Bedrock agent can use AWS's Web Search Tool through Amazon Bedrock AgentCore Gateway.